**Token previews (`event_deltas`) in Claude Managed Agents**

Token previews, requested with `event_deltas`, are text fragments that a Claude Managed Agents session streams ahead of its complete message. They are part of the 2026-07-01 Managed Agents update, and access is gated per organization. Previews are best-effort and never persisted. In the assistant-ui quickstart in anthropics/claude-quickstarts, an organization without the streaming gate runs the same code path: everything still works, and replies arrive whole instead of streaming.